At a nonprofit, communications lead Amara has the organization's identity scattered across Figma files, last year's donor deck, a logo folder, and two font files. She doesn't write code, and she wants Claude's new designs to follow that identity without reminders.

She can create a design system directly from a Claude chat. A design system captures colors, typography, components, and layout patterns so that Claude applies them to each new design and deck. Amara asks Claude to build one, and it can draw on her connected apps, uploaded files, Figma files, decks, logos, and fonts.

The chat route suits her because it works best for brand design systems made of fonts, colors, and guidelines. Design systems are in beta on Pro, Max, Team, and Enterprise plans. On Enterprise, an owner must first turn on Design systems in Organization settings > Artifacts.